**Q: Is there any way to find out whether the Claude API changed my input before the model saw it?**

Yes. In the beta Messages API (`POST /v1/messages`), the returned `BetaMessage` object has an optional field called `input_transformations`. It lists two kinds of things: changes the API made to your request's input before showing it to the model, and blocks that failed a binding check but were left unchanged. A binding check tests whether a block you send back, such as a `thinking` block, matches the model, conversation, organization or end user it was created for.

The array holds one entry per block, and the entries follow the order of your request. To receive it, send the header `anthropic-beta: thinking-binding-controls-2026-08-01`.